**Q: Beyond accuracy, which business and privacy rules should I enforce on a Claude customer support chatbot?**

Three guardrails cover this ground:

- **No contractual commitments.** Make sure the agent doesn't promise things or enter agreements that it has no authorization to make.
- **No competitor mentions.** Add a competitor mention filter, which keeps the focus on your brand and keeps competitors' products and services out of replies.
- **No unnecessary PII.** Strip personally identifiable information (PII) from responses unless including it is explicitly required and authorized.

Note that the PII exception has two parts: the information must be required, and its inclusion must be authorized. These steps supplement Claude's inherent resilience to misuse and inappropriate responses.